A customer success manager named Tom knows he has a meeting with a customer this week, but he can't remember who from their side is joining. He asks Claude for a briefing and gives only the company's name.

That is enough to start the call-prep skill in the Common Room plugin, because the company name is required and attendee names are optional. If a `~~calendar` connector is available, the skill has Claude search upcoming meetings with that company to surface attendee names, the meeting time, and any notes or agenda. This fills the gaps Tom left.

If Tom names no attendees and no calendar match turns up, Claude asks him: "Who will be on the call from [Company]? I can research each attendee to make your prep more useful."